**Q: If a Slack discussion went quiet and I want to pick it up again, I figure a fresh thread is the tidy move. Does the slack-messaging skill agree?**

It does not. The slack-messaging skill, found in the partner-built Slack plugin in the anthropics/knowledge-work-plugins repository, says not to start a new thread to continue an existing conversation; find the original message and reply to it. Its wider etiquette separates two cases. When responding to a specific message, reply in a thread, which keeps the main channel clean. When starting a new topic, making an announcement or asking a question to the whole group, post in the channel rather than in a thread.